**Q: Steps to mark a query as officially approved in Claude Data?**

That is called certifying a query, and it's a beta feature. Anyone with write access to a Data artifact can do it:

1. Open a chart's query and edit it.
2. Turn on "Certify query."
3. Put any instructions for Claude in "Additional context."
4. Click "Test."
5. Click "Publish."

The query shows as certified once a check finishes, so the status follows that check. Claude can reuse certified queries when building new dashboards, and charts built on them carry a badge. Certified queries are on by default on Team plans and off by default on Enterprise plans.